A data engineer signed in to Claude Code through an Anthropic profile some time ago. Today his requests stop with an expiry notice, and he needs to get a pipeline fix out before the evening run.

When an Anthropic profile login expires, Claude Code shows an authentication error telling him to re-authenticate that profile. The wording varies, and some versions offer the `/login` command as an alternative:

```
Anthropic profile login expired · Re-authenticate your Anthropic profile
Login expired · Run /login to sign in again, or re-authenticate your Anthropic profile
Anthropic profile login expired · Run /login to use your claude.ai account instead, or re-authenticate the profile
```

With the first message, re-authenticating the profile is the only step named. The second lets him sign in again with `/login`. The third offers `/login` as a way to switch to his claude.ai account. All three appear under Authentication in the Claude Code error reference.